**Work that gains from parallel exploration in Claude Code**

A bug with several plausible explanations can be resolved faster when each theory is tested at the same time. A change spanning frontend, backend, and tests can have one owner per layer. A new module can be split into pieces whose owners don't step on each other, and a research or review question can be examined from different sides before the findings are shared and challenged. These four situations are the strongest fits for agent teams in Claude Code, an experimental feature that is disabled by default.